**MCP Tasks with external job systems**

MCP Tasks, the Model Context Protocol extension for long-running operations, has a recommended pattern for servers that wrap an external API that already uses job IDs. Cloud deployments, async APIs and queued work are examples of such systems. The MCP server returns a task at the moment it creates the job, and it resolves that task when the job completes. In between, the client polls the task with `tasks/get`.